After a fitness-coaching bot switches Claude models once, its system prompt gains a line reading "Running on backup model" and keeps it for the rest of the chat. Preserved-thinking breaks start appearing right after.

The switch is not the edit: a model change alone never fails the prefix check, which verifies that the conversation before a `thinking` block is unchanged. The break comes from what the app changed at the switch and carried forward. A lingering fallback banner or a prompt keyed to whichever model answered last shows up as `system_rerendered`. A tool list that changes with the route shows up as `tool_set_changed` or `tool_schema_changed`. Thinking stripped on the switch shows up as `predecessor_missing`.

The developer should inspect the request pair just after the switch, send the same `system` and `tools` where one model checks another's blocks, and leave all thinking in place.